An advisor handed every entitled model may read the list as "I have to evaluate all of these to pick a benchmark." A brief shortlist avoids that, anchored on the household's real asset-class split, bracketing it, and saying what each model is for. Choosing stays with the advisor when no model is assigned: no model, risk profile or stock risk-based sleeve is chosen by Claude, and the mapping waits for the pick. Any BlackRock-sourced suggestion is labelled as BlackRock Advisor Center's option rather than Claude's own recommendation. These instructions belong to portfolio-rebalance-review, a skill in Anthropic's Claude for Financial Advisors plugin.